Three months after his teams began having Claude run tests and builds on its own changes, Ravi, a VP of engineering, has only anecdotes about whether it helped. He wants numbers for a quarterly review.

Claude Academy's AI-native SDLC playbook calls this practice a feedback loop and names indicators for it. The leading indicator is the first-pass CI success rate for agent-written changes, which the CI system already supports.

There are two lagging indicators. Review time per pull request (PR) comes from the PR metadata, and it should fall once the tests catch what reviewers used to catch. The change failure rate comes from an incident tracker. Ravi can therefore draw his figures from three places: the CI system, the PR metadata, and the incident tracker.